To save colleagues a click, Hana embedded the company's Claude Code sign-in page inside her research lab's intranet portal. A postdoc tries it, and the browser shows: "This request came from another site and was blocked".

Nothing is broken. The page belongs to Claude apps gateway, the service the lab's developers sign in to through their identity provider. The message means a form was submitted by POST from another site and was blocked as protection against cross-site request forgery (CSRF), an attack in which one site submits a form to another on a user's behalf. For embedded pages like Hana's, and for proxied pages, this block is the expected behavior.

The postdoc should open the verification link directly in the browser instead of going through the portal's embedded copy.